A yoga studio owner gets an insurance bill from the same company every month. He is tired of looking at it and asks whether it can simply go out without review.

The ap-processor skill in Anthropic's Small Business plugin warns against that. Recurrence reveals the account code, the category a bill is filed under, but says nothing about whether this month's amount is right. Rate increases arrive inside recurring bills, and an auto-approved payment run is where they slip past.

The skill tells Claude to code the recurring bill automatically, include it in the payment proposal, and flag any change in the amount. In its example, an insurance bill moved from USD 1,410 to USD 1,690, up 20%, and Claude points that out. The owner may have agreed to the increase, the skill notes, but often they did not.